Focusing on core use case value beats chasing features or pursuing "AI for AI's sake," according to a webinar from Anthropic and Asana about Claude-powered AI agents. The session sets out to explain why that is so. It files the argument under the heading "Core value over feature chasing," and viewers can watch it on demand on claude.com under the title "How Anthropic and Asana transform work at scale with AI agents."